Every evening, data analyst Hana closes her terminal, and every morning she resumes yesterday's Claude Code session. She works in auto mode, where a permission classifier reviews Claude's actions. Because resuming starts a new process, she wondered whether the classifier had to rebuild its cached prompt from nothing each morning, and she had thought about leaving the terminal open overnight.

An improvement in Claude Code 2.1.281, released on September 23, 2026, covered her routine. After a session was resumed in a new process, auto mode's permission classifier could reuse the prompt cache it had built earlier, where previously it rewrote that cache. The change concerns sessions that use auto mode and are resumed in a fresh process. Hana keeps resuming as before and checks with `claude --version` that she is on 2.1.281 or newer.